**Q: I'm new to Claude and trying to map out my options. I keep seeing cloud names next to Anthropic's own API. Where can I actually use the Messages API?**

There are seven platforms. The Messages API, which gives you direct prompting access to Claude models, is available on:

1. The Claude API
2. Amazon Bedrock
3. Amazon Bedrock (bedrock-runtime)
4. Claude Platform on AWS
5. Claude Models on Google Cloud (Anthropic managed)
6. Claude Models on Google Cloud (Google managed)
7. Microsoft Foundry

Grouped by provider, that is the Claude API, three AWS offerings, two Google Cloud variants and Microsoft Foundry. The Messages API is marked stable on each of the seven, and its status on each is "Available" for all models.